**Handling Retina screens when drawing static images in a Zoom app**

On a Retina or other HiDPI display, a Zoom app treats position and size differently. The scaling ratio from `window.devicePixelRatio` is applied when drawing to the canvas and stays applied to width and height, but it is divided out of the x and y coordinates that get passed on. Images covering the full screen may also need tiling. This guidance comes from the Layers API reference in the partner-built Zoom plugin (Anthropic's knowledge-work-plugins repository), which gives it because the Zoom Apps SDK's `drawImage()` does not directly support HiDPI image sizes.